**Troubleshooting: "We see a HIPAA label, so can we start using PHI?"**

**Applies to:** Claude Enterprise organizations that have applied the unified HIPAA configuration, the setting that extends the Business Associate Agreement (BAA) to unified Claude, Claude Code cloud sessions, cloud scheduled tasks, and Remote Control.

**Short answer:** Not on the label alone. Keep protected health information (PHI) out of newly covered features until every check that applies has passed.

**Checks and what each one proves**

| Where | What to look for | What it confirms |
|---|---|---|
| Organization settings > Data and privacy | The unified HIPAA configuration shown as applied | The configuration itself |
| Cloud features | At least one hour has passed, and an Owner has turned on the feature you plan to use | That cloud feature is ready |
| Claude Code (local mode) | After a restart, `/status` lists HIPAA on the Organization configuration line | Local coverage only |
| Claude Desktop | After a restart, a HIPAA configured label in the title bar | Local coverage only |

**Common causes of confusion**

- *An older label.* An organization that was already on the Claude Code and Cowork (local mode) configuration can see an older HIPAA label. It does not confirm the move.
- *A passing local check.* Neither `/status` nor the Desktop label shows that the unified configuration is applied.
- *No label on a Mac.* Open the sidebar in Claude Desktop to see it.

**Still unsure?** Ask your Anthropic account team about the configuration, the BAA, or the Implementation Guide. Without an account team, contact the support team. Leave PHI out of the request.